**A conversation about testing prompt caching with no logs to read**

*Two engineers are looking at an inventory agent built on the Claude API. It has never recorded usage figures.*

**Priya:** I added the caching markers last week, and the code looks right. How do I know the prefix is really being reused?

**Tomás:** Reading the code won't settle it; the usage meters do. With no usage history, you write a cache probe. That's a throwaway script that sends one request twice and looks at the usage reported on each response.

**Priya:** Could I send "hello" two times and be done?

**Tomás:** No. The request has to represent the agent's real traffic, with its real system prompt and tools. The minimum cacheable prefix depends on the model, so a tiny prompt may not cache at all.

**Priya:** My request builder puts the current time into the prompt. Does that matter?

**Tomás:** It does. The two requests must be byte-identical, so build the request once and send that same payload both times. Note separately that dynamic content above a cache breakpoint breaks caching in production.

**Priya:** Then I'll run it right now.

**Tomás:** Get approval for the spend first, because those are two billed Claude API calls using real tokens. What do the agent's tools do?

**Priya:** One of them adjusts stock counts.

**Tomás:** That tool mutates state, and a probe may execute the project's tools. Point the run at a scratch environment so the live counts stay as they are.